A small `anthropic_beta_agent` resource for the Anthropic Terraform provider (beta) sets a name, a model, a system prompt, and tools for a Claude Managed Agents agent:

```hcl
resource "anthropic_beta_agent" "assistant" {
  name = "quickstart-assistant"

  model = {
    id = "claude-opus-5-6"
  }

  system = "You are a concise, careful assistant."

  tools = [
    {
      agent_toolset_20260401 = {
        configs = [
          { web_search = { enabled = false } },
          { web_fetch = { enabled = false } },
        ]
      }
    },
  ]
}
```

Note that `model` is an object whose `id` field holds the model name. The block can also carry a `description`. Creating it requires an organization with Managed Agents access.